**I have an AWS session token as well as my key pair. Where does it go in a curl call to List Sessions on Bedrock?**

Put it in the `x-amz-security-token` header. The reference curl example for List Sessions (Amazon Bedrock), the beta endpoint that lists Managed Agents sessions, passes the three AWS credential values in two places:

```bash
--aws-sigv4 "aws:amz:$AWS_REGION:bedrock" \
--user "$AWS_ACCESS_KEY_ID:$AWS_SECRET_ACCESS_KEY" \
-H "x-amz-security-token: $AWS_SESSION_TOKEN"
```

The access key ID and secret access key go in `--user`, where they feed the AWS Signature Version 4 (SigV4) signing that `--aws-sigv4` turns on. The session token travels in its own header and is not part of the `--user` string. Keep the double quotes around that header so the shell substitutes the value of `$AWS_SESSION_TOKEN`.